**My handler refused a path outside the project root. Should the agent loop stop there?**

*I raise an exception at the moment, which ends the whole conversation with Claude.*

Send the failure back to Claude instead. For both the bash tool and the text editor tool in the Claude API, an error is reported as a `tool_result` that has `is_error` set to `true` and carries the error text in `content`:

```json
{
  "type": "tool_result",
  "tool_use_id": "...",
  "content": "Rejected: path escapes the project root",
  "is_error": true
}
```

This gives Claude the chance to recover. The same shape covers other errors from these two client-executed tools, such as a `str_replace` with zero or multiple matches, or a bash command that your allowlist rejected or that hit your timeout.